A backend developer at a game studio runs the full test suite before lunch and comes back to find it still going. She is getting her codebase ready for AI agents and wonders whether that slow run matters.

It does, because agents rely on deterministic checks, such as tests and lint rules, to show whether their work is correct. Anthropic's December 17, 2026 article "The path to an AI-native SDLC: where and how to start" tells teams preparing a codebase for agents to measure how long their test command takes. The threshold it gives is about two minutes. If the command runs longer than that, the team should find a faster subset of tests for the area it plans to change. For the developer, that means timing the command, then picking out the tests that cover the part of the game she is about to modify.